**Q: So I'm putting slides together with the Sunset Boulevard look from Anthropic's theme-factory skill, and I get that the orange and coral are accents. But which color goes behind things, and which one do I write in?**

Use Warm Sand (`#e9c46a`) behind things and Deep Purple (`#264653`) for the words. In the Sunset Boulevard theme, part of the theme-factory skill in the anthropics/skills GitHub repository, Warm Sand is assigned to "Highlighting and backgrounds" and Deep Purple to "Dark contrast and text."

Your reading of the other two colors is correct. Burnt Orange (`#e76f51`) is the primary accent and Coral (`#f4a261`) is the secondary warm accent. Those four colors make up the whole palette.